**Will Claude reason before it reaches for its first tool?**

The answer is always, sometimes, or never, depending on configuration in the Claude API. Reasoning that precedes the opening call every time is the behavior of extended thinking, a deprecated type. Reasoning that shows up there only when the request calls for it comes from adaptive thinking. Two types put no reasoning at that point in the tool loop: `"between_tools"` offers none, and `"disabled"` yields no thinking at all.